**Q: I paid for a commercial bar prep course with its own calendar. Can I run the law-student plugin's study plan on top of it?**

You can use it as a supplement, but not as a second full curriculum. The study-plan skill in the claude-for-legal law-student plugin says its plan can supplement a commercial prep course, warns against running two full curricula against each other, and tells you to use one as primary. When your profile names a structured commercial course, the skill has Claude ask you to pick a role and record it as `prep_course_mode: supplement | replace`. In supplement mode the course stays primary, and the plan adds only weak-subject drilling and targeted practice. In replace mode the skill builds the whole plan and you drop the course calendar.